**Three sources of prefix changes and their append-only replacements**

A thinking block that goes back to Claude Opus 5.6 is checked against its prefix, meaning the `system` prompt (`system_` in the Ruby SDK, `System` in C# and Go), the `tools` (`Tools` in C# and Go), and the earlier messages. The default result of any change there is a "bound to a different conversation" 400 error, so conversations have to grow by appending only. Three situations can disturb the prefix.

New instructions are the first. An application that wants different behavior halfway through appends a message with `role: "system"`, provided its platform supports that. Claude Opus 4.7, 4.6, 4.5, 4.1, and Claude Sonnet 5 lack support for such messages, so code on those models adopts the pattern only when it switches.

A changing tool set is the second. Tools can be added or removed in a system message, a beta feature that needs the beta header for the platform. Like the instruction pattern, it preserves prompt cache hits.

The third change comes from outside the application. With the MCP connector, a server's tools can change during a conversation, and without a pinned tool list that change can fail the check. Pinning the list, also in beta, addresses this.

After the replacements are in, the prefix check test finds edits that remain. It belongs on Claude Opus 5.6. An early run on Claude Opus 5.5 is possible, but it covers neither MCP tool lists nor progress updates, which are the `thinking` blocks holding text between tool calls.